**Midpage Legal Research: can Claude find an opinion if I don't have the citation?**

Yes. The Midpage Legal Research plugin, listed in the Claude marketplace, gives Claude three ways to search court opinions: by legal issue, by citation or by keywords. A citation works when you already know which case you want. Without one, you can describe the legal issue that you are researching, or supply keywords, and have Claude search opinions on that basis. The plugin's coverage is US law, and its listing says that you need a Midpage account to use it.